Suppose a team wants both Claude Opus 5 and Claude Sonnet 5 in the model picker, with faster but costlier responses available only on Opus 5 during Code sessions. In Claude Desktop on third-party (3P) 20.10192.0 or later, the administrator writes:

```json
{
  "inferenceModels": [
    { "name": "claude-opus-5", "supportsFastMode": true },
    "claude-sonnet-5"
  ]
}
```

Because `claude-sonnet-5` carries no mark, users can't enable fast mode for it. For `claude-opus-5` they can, provided the provider offers fast mode for that model. The difference comes from the `supportsFastMode` field.